When someone connects a Slack workspace, or a whole Enterprise Grid organization, to an organization for Claude in Slack, the event appears in the activity feed of the Claude Compliance API. An administrator who wants to find those connections calls `GET /v1/compliance/activities` and looks for entries whose `type` is `slack_workspace_claimed`. Each such entry has `slack_team_id` as a string, and it may also have `scope`, since that field is optional.